**Setting up a place for brand-wide notes in Claude Managed Agents**

Before sessions can share promotions, sizing guidance and stock notes, those notes need somewhere to live. In Claude Managed Agents that place is a memory store, a beta resource holding files that remain after a session ends. With an API key that has access to the beta, a developer using the Anthropic Python SDK supplies a name and a description to `create` under `client.beta.memory_stores`:

```python
from anthropic import Anthropic

client = Anthropic()
catalog = client.beta.memory_stores.create(
    name="Product Catalog Notes",
    description="Current promotions, sizing guidance, and stock notes.",
)
```

When it is no longer needed, `client.beta.memory_stores.delete(catalog.id)` removes it.